**Read and change plugins on a Claude Tag bundle. Python. Which calls?**

Two beta methods in the Anthropic Python SDK cover this, both on `client.beta.organization.claude_tag.bundles.plugins`. To read the plugins, call `retrieve(bundle_id)`, which issues GET /v1/organizations/claude_tag/bundles/{bundle_id}/plugins. To change them, call `update(bundle_id, **params)`, which issues POST against that identical path.

```python
plugins = client.beta.organization.claude_tag.bundles.plugins.retrieve(bundle_id)
plugins = client.beta.organization.claude_tag.bundles.plugins.update(bundle_id, **params)
```

Here `bundle_id` identifies the bundle and `params` holds the update's request parameters. The return type doesn't depend on which call you make: reading and updating each give back a `BetaClaudeTagBundlePlugins` object.